Extended thinking on Claude Platform is the mode selected by `thinking.type: "enabled"` together with a `budget_tokens` value, which gives Claude a token budget for reasoning before it answers. The feature is legacy and deprecated, and its recommended replacement is adaptive thinking. Support ends with the newer generations: Claude 4.7 and later models do not accept extended thinking, and a request that uses it on one of those models is rejected with a 400 error.